A customer support specialist for a language-learning app spends part of each week reading star ratings and comments in two app stores and answering them. Beta testers send notes too, and crash reports arrive on top of that. She wants one place to ask about all of it.

The store feedback feature of the Expo connector, listed on the Claude marketplace, reads App Store and Google Play reviews and replies to them. It also reads crashes and TestFlight feedback.

Its tools include these three:

```
appstore_reviews
appstore_reply_review
appstore_delete_review_response
```

Going by their names, the first concerns the reviews, the second replying to a review, and the third deleting a response to a review. The listing separates two levels of access: reviews can be read and answered, while crashes and TestFlight feedback are described as things the Expo connector reads.